If step B cannot start without step A's output, the work has to move through stages in a set order. Each stage's agent takes its inputs, decides, calls tools where needed, and hands results onward. Waiting on the prior step adds latency, but narrowing every agent to a single subtask can raise accuracy. Anthropic's article "Common workflow patterns for AI agents—and when to use them" names this arrangement the sequential workflow.